**Before and after an `ant` CLI session that manages Claude telemetry destinations**

Telemetry destinations are the OTLP endpoints that receive OpenTelemetry spans from the Claude API. Through the Admin API's telemetry destinations methods you can create, list, test, change and delete them, and add or remove one workspace. Most surprises in a CLI session come from credentials, so work through these stages.

**Before: identify the platform.** On the Claude API, you sign in to the CLI as an admin. On Claude Models on Google Cloud (Anthropic managed), you do not run `ant auth login` at all. Google Cloud credentials do the work there, and other CLI credentials, such as `--profile` and `ANTHROPIC_API_KEY`, must be cleared. The same Google Cloud credentials serve the SDK and HTTP requests, and cURL calls use the organization-level base URL that ends in `/claudeOrganization/invoke`.

**Before: leave API keys aside.** On the Claude API, changes made with a Console Admin API key are always refused, and other API keys are refused by default. Unattended work should use an `org:admin` token for a service account with the admin role. This matters most for jobs that rotate the secrets in a destination's headers: after a refusal the old secrets stay, and delivery breaks when the observability platform revokes them.

**During: note the printed profile name.** A Claude API sign-in with `--profile` activates that profile and prints the name of the one it replaced.

**After: switch back.** Until you do, SDK clients and `ant` commands without an explicit profile run under the admin profile, unless `ANTHROPIC_API_KEY` is set. Run `ant profile activate` with the name you noted.